# Annotated run: following one question through a Claude API research agent

An analyst asks, "How did revenue growth differ among the largest electric-vehicle makers last quarter?" Answering takes figures that are current and arithmetic that goes beyond a glance. A question with both needs is the intended case for pairing two Anthropic-provided tools, web search and code execution. The request carries this `tools` array (the rest of the request is omitted):

```json
{
  "tools": [
    { "type": "web_search_20260209", "name": "web_search" },
    { "type": "code_execution_20260521", "name": "code_execution" }
  ]
}
```

**Stage 1: search.** Claude uses `web_search` to locate sources reporting each company's results. This is the gathering half of the pair.

**Stage 2: run code.** With the numbers collected, Claude writes Python and runs it through `code_execution` to calculate growth rates and lay them out in a table. The same tool could draw a chart instead. The Python runs server-side, so the analyst's application never has to host or manage a sandbox.

**Stage 3: search again, if needed.** Suppose the table comes out with one manufacturer's prior-quarter figure missing. Claude can return to `web_search` to fill that hole. The step is optional, and a run whose first pass leaves no gap can skip it.

The division of labor here recurs across Claude Platform. Common agent patterns put a tool that gathers or discovers next to a tool that processes or acts, so that the two cover complementary stages of a workflow. Text editor with bash and web search with web fetch are other examples. Each pairing is a place to begin and none is mandatory, so the array above can take on further tools when the analyst's task calls for them.